Add organization is the section on the Organizations page of the Claude for Government tenant view for creating a new organization. A tenant administrator expands it, completes the form, picks the organization's billing account, and selects Add. Next, on Seats, the administrator assigns the organization seats from that billing account's pool and selects Save. The new organization also needs a routing rule of its own.